Literary translation, code generation that carries security requirements, tone-sensitive professional communications, and research that needs multi-step reasoning with validation are four kinds of work that Anthropic's "Building Effective AI Agents" guide says one workflow handles especially well. The guide ties its recommendation to having clear criteria for evaluation and to refinement through AI feedback loops adding demonstrable value. That workflow, where a generator revises content based on an evaluator's feedback, is the evaluator-optimizer pattern.